**Am I right that city lookup in Amadeus Travel Builder needs a country every time and always gives back an IATA code?**

No, neither holds. The `city-search` component of the Amadeus Travel Builder plugin for Claude is for writing application code that calls the Amadeus Travel Builder APIs to match a typed city keyword to cities. Scoping that keyword to a country is optional, so a search can be made with or without one. Matched cities come with their coordinates, while the IATA city code is included only when the city has one. Code that uses the results should therefore allow for a city that has coordinates and no IATA city code.